If an MCP server lives at `https://mcp.example.com/tickets` and a different server answers at `https://mcp.example.com/tickets/admin`, the second sits under the first one's path. That layout isn't permitted for a Keycloak realm serving self-hosted Claude Managed Agents. The deployment's operator has to list the realm's one MCP server alone, by its full URL, with nothing else beneath it. The Keycloak administrator passes this requirement on during the operator briefing.